**Q: Debugging failed MCP webhook deliveries. Why doesn't `deliveryStatus.lastError` show my endpoint's response body or status line?**

That is by design. In SEP-3415, the Model Context Protocol (MCP) Events Extension (created 2026-10-05, status Final), `deliveryStatus.lastError` is a fixed category string only. It never contains raw endpoint bodies, headers or status lines.

The restriction exists because webhook mode makes outbound requests to URLs that clients supply. Echoing detailed responses back to the subscriber would create a response oracle, a way to probe internal services through error detail. Expect the field to tell you the category of the failure and nothing from the raw response itself.